# Questions about reading a Claude API `FederationRule` object

Creating a federation rule with `POST /v1/organizations/federation_rules` returns a `FederationRule` object. It describes a rule that mints OAuth access tokens for external OIDC identities through token exchange.

**Why are there both `workspace_id` and `workspace_ids`?**
The singular field is a legacy binding to one workspace. The plural field lists the tagged IDs of the workspaces where the rule is enabled. Use it, together with the `/federation_rules/{federation_rule_id}/workspaces` sub-resource, to manage enablement.

**What does an empty `workspace_ids` mean?**
The list may be empty for an older rule that has only the legacy `workspace_id` binding, so check that field before concluding anything.

**Does a short `workspace_ids` list always limit the rule?**
No. When `applies_to_all_workspaces` is true, exchange disregards the list, even a non-empty one, and the rule is enabled in all of the organization's workspaces, including those created afterward. When a rule is created without that flag set to true, `workspace_id` is mandatory, and the sub-resource adds more workspaces.

**Why is `attributes` null?**
Support has not arrived yet. The field is intended for CEL expressions in the form `{name: expr}` that pull named values out of claims. It always reads as null, and sending a non-empty value returns 400.

**How can an archived rule be recognized?**
Its `archived_at` field is set. Such a rule rejects token exchange.

**Who changed the rule?**
Three fields record the actors: `created_by_actor_id` for creation, `updated_by_actor_id` for the latest update and `archived_by_actor_id` for archiving. Each holds a tagged ID with a `user_` or `svac_` prefix, or null.